When a Zoom Video SDK app on Linux reconnects, or when a device changes, the app should handle the event as a first-class state transition. The same app should reconcile each move between subscribed and unsubscribed for its video, audio and share streams, and it should use user/session IDs as the keys for participant state. All three practices come from the event/state handling check of the Video SDK Linux preflight runbook, in the partner-built Zoom plugin of Anthropic's knowledge-work-plugins GitHub repository.